**The Claude Partner Network and Its Reseller Program**

Anthropic built the Claude Partner Network with two aims: to help any partner build a Claude practice, and to assist customers in finding qualified partners who can bring Claude into their businesses. The company has committed $100 million to support partner training, dedicated technical support and shared marketing.

Two partner roles exist within the network. A reseller sells Claude to its own customers and holds the commercial relationship with them. A services partner helps customers deploy Claude and build with it. The roles are not exclusive, and many partners do both.

Anthropic gave the first role a dedicated program when it announced a reseller program for the Claude Partner Network. The launch covered two countries, Japan and Korea, and nine initial partners.

The company's reasoning was that businesses have long relied on trusted local partners to adopt new technologies, and that as more of them move AI into production, they need partners with deep technical expertise and strong support behind them. Anthropic said the program would help businesses work with partners in their local languages and currencies, and through existing contracts with the authorized partners they already use.

The reseller program adds a purchasing route without removing the others. A business can still buy Claude directly from Anthropic, or through Amazon Bedrock, Google Cloud and Microsoft Foundry. For a partner, reselling is one more way to serve its customers.